While drawing an architecture diagram for a trivia-game backend, a developer puts the Claude model inside the box labeled `us-east-2`, since every call goes to that region's hostname. A reviewer asks whether the model really runs there.

It isn't guaranteed to. On Claude Platform on AWS, each workspace is bound to one AWS region, and that binding controls two things: which gateway endpoint the app calls, and where AWS-side resources such as IAM, CloudTrail and billing are scoped. It does not pin where model inference runs.

Inference location is a separate choice between US and Global. To pin it, the developer sets `inference_geo` on each request, which Claude 4.6 and later models support, or configures a workspace default with `default_inference_geo`. Choosing US keeps inference within US data centers at a 1.1x pricing multiplier. With neither set, requests use `global`, so the diagram should show inference outside the regional box.